`allotrope_from_file` is the function of the allotropy Python library that the instrument-data-to-allotrope skill (Anthropic's Bio-Research plugin) shows for converting an instrument file to ASM, the Allotrope format. It is imported from `allotropy.to_allotrope` and is called with a file name and a member of the `Vendor` enum, which comes from `allotropy.parser_factory`. Looping over `Vendor` and printing each member's `name` and `value` lists all supported vendors.

```python
from allotropy.parser_factory import Vendor
from allotropy.to_allotrope import allotrope_from_file

# List all supported vendors
for v in Vendor:
    print(f"{v.name}: {v.value}")

# Convert file
asm = allotrope_from_file("data.csv", Vendor.BECKMAN_VI_CELL_BLU)
```